**`onUserJoin` in the Zoom Video SDK for Windows**

`onUserJoin` is the delegate callback that receives a list of users who have joined the session, passed as `IVideoSDKVector<IZoomVideoSDKUser*>* userList`. According to the Zoom plugin's `video-sdk/windows` skill, the handler should walk the list with `GetCount()` and `GetItem(i)` and subscribe to remote users only. The current user must always be excluded with the check `if (user != myself)`. `SubscribeToUser` below is the skill's helper for subscribing to a user's video canvas.

```cpp
void onUserJoin(IZoomVideoSDKUserHelper*,
                IVideoSDKVector<IZoomVideoSDKUser*>* userList) override {
    IZoomVideoSDKUser* myself = sdk->getSessionInfo()->getMyself();

    for (int i = 0; i < userList->GetCount(); i++) {
        IZoomVideoSDKUser* user = userList->GetItem(i);
        if (user != myself) {
            SubscribeToUser(user);
        }
    }
}
```